# Decision Guide: What to Ship When Deploying Claude Desktop on Windows

Four questions settle what a Claude for Government deployment should deliver to Windows devices.

**Do users need Cowork or Advanced file analysis in Chat?**
Ship the `.msix` package. Cowork (the agentic workspace in Claude Desktop) and Advanced file analysis in Chat are available from no other install type on Windows. If devices have a legacy `.exe` install, replace it with a current version of the `.msix`.

**Can the network reach `downloads.claude.ai`?**
If it cannot, deploy the offline installer. That installer includes the components that the app otherwise downloads from `downloads.claude.ai`. A device that already has the standard package follows a separate procedure for replacing it with the offline package.

**Does your software intake process name MSI or EXE specifically?**
Claude Desktop is packaged as MSIX, which is neither of those formats, so confirm that intake accepts MSIX. When a management system deploys an MSIX package, it installs without prompts, and it takes no vendor-specific switches.

**Will people work in Code?**
The need for Git for Windows depends on the Claude Desktop version and on how Code is used.

| Situation | Git for Windows |
| - | - |
| Code session that uses a Git worktree | Needed |
| Hooks written for Bash | Needed |
| Any Code session on versions earlier than 2.9939.2 | Needed |

On versions earlier than 2.9939.2, install Git on the devices of users who will work in Code. Alternatively, switch **Code in Claude Desktop** off under Product availability, which keeps users from being prompted to install Git.